`verify-sandbox` in openshell-policy (Claude Managed Agents on NVIDIA OpenShell) also runs when a sandbox is reused or restarted, proving its current policy against base plus the ceiling as it stands now. Only `exceeds_boundary`, reported with its own exit code 4, leads to replacement from a freshly proved starting policy. With no answer (an untrusted ceiling, a prover result of `unsupported`, `inconclusive`, `invalid_input` or `error`, or a failure of agentpolicy itself), no worker runs and the sandbox is kept. Before any proof, a sandbox is replaced if it was made for another profile or agent or has lost the base rules.